When packaging a Claude skill ends with reported errors and no zip file, the skill may have failed the automatic validation that precedes packaging. That check covers things such as the YAML frontmatter of the skill's SKILL.md file and its directory structure. The way forward is to correct the validation errors and then repeat the command:

```bash
scripts/package_skill.py <path/to/skill-folder>
```

Reporting errors and exiting without a package is how the skill-creator guide, in the plugin-dev plugin of anthropics/claude-plugins-official, describes the behavior of `package_skill.py` on failed validation.